**How do I extract fields whose names I can't predict?**

*I'm new to the Claude API. I want structured outputs to return the labels and values from spec sheets, but every sheet uses different labels. How do I write a JSON Schema for that?*

Turn the labels into data instead of object keys. An object in a structured outputs schema can hold only the keys you list ahead of time, because `additionalProperties` must be `false`. An array avoids the problem: each item carries the label in `key` and its content in `value`.

```json
{
  "type": "array",
  "items": {
    "type": "object",
    "properties": {
      "key": { "type": "string" },
      "value": { "type": "string" }
    },
    "required": ["key", "value"],
    "additionalProperties": false
  }
}
```

Every item object has the same two declared keys, so the schema is valid however the labels vary between sheets.